Nadia, a release manager at a logistics firm, learned days late that someone had put one of the team's Claude API deployments on hold. She wants a chat message whenever a deployment is stopped, resumed or otherwise changed.

Six event types in the Claude API's beta webhooks cover deployments: `deployment.created`, `deployment.updated`, `deployment.paused`, `deployment.unpaused`, `deployment.archived` and `deployment.deleted`. Each one carries `deployment_id`, the ID of the deployment that triggered the event. Her developer reads the event name from `data.type` and builds the message from it in plain Python:

```python
data = payload["data"]
if data["type"] == "deployment.paused":
    message = f"Paused: {data['deployment_id']}"
elif data["type"] == "deployment.unpaused":
    message = f"Unpaused: {data['deployment_id']}"
```

The resume event is spelled `unpaused`. The handler should identify the deployment through `deployment_id`, not through the deprecated `id` field in `data`.